Destroying an `anthropic_workspace` resource through Anthropic's beta Terraform provider archives the workspace for good, and the workspace's API keys end with it. The `anthropic_skill` resource has a similarly wide effect: its destruction deletes every version of the skill. Review the plan with whoever owns these resources, and run `terraform destroy` only after they agree. What destruction does to other resource types is described on the provider's deletion protection page and in the Terraform Registry.